**Q: Chatty question, sorry! I'm building an inventory dashboard where Claude crunches stock data and draws a chart. Could the dashboard offer both the original dataset and the chart straight from Anthropic's storage?**

The chart, yes. The dataset, no. What you describe is a typical pairing of the Claude Files API with the code execution tool. You upload inputs such as datasets or documents, send them to the tool by `file_id` in a `container_upload` content block, and afterwards download what the tool generated, such as charts.

Downloads cover only files that the code execution tool or skills created. Your stock data is an uploaded input, so its `downloadable` field is `false`. Serve the original from your own storage. Also check which models support your file type with the code execution tool.